When a Claude for Government member belongs to several directory groups that are each mapped to a seat tier, only one tier can apply, and the group ranked highest in the directory group order decides which. This rule arrived with release 2026.10.23.2 as a change to directory sync, also called SCIM. The release note warned that some members might change seat tier as a result.